Portfolio work is represented by four tools in a Morningstar connector for Claude: `Morningstar-portfolio-analysis-tool`, `PortfolioIntelligenceUi`, `PortfolioIntelligenceData` and `Portfolios`. Beside them sit three tools with the explorer prefix, named for search, filters and filter options: `explorer_search`, `explorer_filters_get` and `explorer_filter_options_get`. Both groups are part of Morningstar Credit Analytics, which is listed in the Claude marketplace on claude.com.